**Code review: an archive script for Google Cloud (Anthropic managed)**

The script under review archives a Workspace through the Claude API's Archive Workspace endpoint on Google Cloud (Anthropic managed).

```bash
curl https://claude.googleapis.com/v1/projects/$ANTHROPIC_GOOGLE_CLOUD_PROJECT/locations/global/claudeOrganization/invoke/v1/organizations/workspaces/$WORKSPACE_ID/archive \
    -X POST \
    -H 'Content-Length: 0' \
    -H 'anthropic-version: 2026-10-21' \
    -H "Authorization: Bearer $(gcloud auth application-default print-access-token)"
```

**Request: approved.** The URL has the right shape, with the project, `locations/global` and `claudeOrganization/invoke` ahead of the archive path. The bearer token comes from `gcloud auth application-default print-access-token`, the gcloud application-default access token used on this platform.

**Error handling: change requested.** The script never examines a failed response. Please handle both endpoint-specific codes. `sandbox_egress_restricted` comes with HTTP 403. `storage_attached_during_archive` comes with HTTP 409 and deserves its own message: the Workspace has been archived, yet External Storage that was attached during the archive is still attached. The message should tell the operator to archive the Workspace again as a caller holding `data-controls:external-storage:attach`, which detaches the storage.

**Output: suggestion.** If the script later prints fields from the returned Workspace object, expect `data_residency` and `tags` to be objects. The example response has `"data_residency": {"allowed_inference_geos": "unrestricted", "default_inference_geo": "global", "workspace_geo": "us"}` and `"tags": {"env": "prod", "team": "platform"}`, a set of key-value pairs.